About 25% more PRs (pull requests) was the gain in output Anthropic reported in August 2026 for one group of Teams & Enterprise adopters of Claude Code. Teams at Adobe, Nuro, Gusto, and Garner Health had already made the same setting their production default, according to Anthropic. It also said that a long-running model such as Claude Opus 5 becomes more practical to leave on a large task for hours, because Claude can work autonomously for longer. The setting in each case was auto mode, which replaces permission prompts with a classifier check.